**Claude Platform on AWS: two differences for self-hosted sandboxes**

Claude Platform on AWS changes two things about self-hosted sandboxes in Claude Managed Agents, the setup where a `self_hosted` environment has the developer's own worker execute the agent's tools. First, the worker authenticates with IAM, where it would otherwise use an environment key. Second, sessions there can't attach memory stores. Both points should be known before choosing `self_hosted` on that platform.